**Zoom REST API error code 1001 (HTTP 404)**

Code 1001 is the Zoom error whose message reads, for example, "User does not exist: user@example.com". The REST API common-errors reference in the partner-built Zoom plugin for Claude, kept in Anthropic's knowledge-work-plugins repository, traces it to passing a `userId` from a User OAuth app. Such an app should put the keyword `me` in the path instead and send the user's Bearer token.

```javascript
// WRONG (User OAuth app)
fetch('https://api.zoom.us/v2/users/user@example.com', {
  headers: { 'Authorization': `Bearer ${userToken}` }
});

// CORRECT (User OAuth app)
fetch('https://api.zoom.us/v2/users/me', {
  headers: { 'Authorization': `Bearer ${userToken}` }
});
```